Berth assignments at a marina are reversible and routine, so the harbor software's developer doesn't want a person clicking through each one that the Claude agent proposes. For a new custom tool in Claude Managed Agents (a tool that the application runs) with no need for `always_ask`, the recommended `permission_policy` is `auto`. The condition is that the client checks `evaluated_permission` on each `agent.custom_tool_use` event before running the call, and `auto` can return `ask` too.

Since `auto` relies on the tool's name and description, "Handles berths" is too vague. The description should state what changes:

```json
{
  "type": "custom",
  "name": "reassign_berth",
  "description": "Move a boat to another berth and free its old one.",
  "input_schema": {
    "type": "object",
    "properties": {
      "boat_id": { "type": "string" },
      "berth": { "type": "string" }
    },
    "required": ["boat_id", "berth"]
  },
  "permission_policy": { "type": "auto" }
}
```

Leave the policy of an existing tool as it is unless asked to change it.